**Q: Am I right that a Canopy project's key is locked once the project exists?**

You are. The Canopy build plan in Anthropic's archived `anthropics/riv2025-long-horizon-coding-agent-demo` repository lists project name and key under general settings, with the note "key not editable after creation".

Project settings for this JIRA-like app also cover issue types, workflow settings, labels, components and custom fields. Workflow settings include board column configuration, status mapping and transitions, meaning which status can go to which. Deleting a label or a custom field shows an impact warning. Two items are marked as future features: custom issue types and the auto-assign rules under workflow settings.